**Q: Autocomplete on `client.beta.sessions` shows nothing like "start run." Is my SDK too old to launch a dynamic workflow?**

Upgrading won't surface such a method, because Claude Managed Agents (beta) has no API call that starts a dynamic workflow run. The agent writes the workflow, and the agent decides whether a run should begin.

You have two ways to influence that decision. One is the agent's `system` prompt, which should say which tasks call for a run. The other is the `user.message` in which you describe the work, and that message can request a run outright, for example: "Check these 80 sources and use a workflow run for it." The agent needs workflows turned on first, through `multiagent` set to `{"type": "multiagent_20261001", "workflows": {"type": "enabled"}}`.